**Claude Code got it mostly right. Do I rewrite my whole prompt?**

When a search gives bad results I reword the query and try again, so that's what I've been doing here too. It's tedious, especially when only one thing was wrong.

**Answer:** There's no need to restate the request. Treat Claude Code like a colleague whose draft you're reviewing, and simply point out the problem. If its fix altered a function that other code depends on, you could reply:

> "That changes the public API; keep the signature the same."

Claude adjusts only that point and keeps everything else from its first answer. The reword-and-retry habit belongs to search engines, while here a one-line correction does the job.